# Briefing for Clinical Professors: What `ramp` Draws From Your Setup

**Subject.** The `ramp` skill belongs to "Claude for Law School Clinics", the legal-clinic plugin in Anthropic's GitHub repository anthropics/claude-for-legal. It onboards new students each semester with clinic procedures, a tool walkthrough and practice exercises ahead of real cases.

**The problem it addresses.** By the skill's account, a clinic's whole workforce turns over each semester. Incoming students need procedures, case management, filing conventions and practice-area basics before they can contribute, and the traditional route is weeks of PDFs plus the same questions to the professor every semester.

**What it depends on.** The skill interactively teaches the handbook, filing guides and local rules that the professor uploaded during cold-start setup. It reads `~/.claude/plugins/config/claude-for-legal/legal-clinic/CLAUDE.md` for the clinic profile, practice areas, jurisdiction, handbook path, supervision style and practice-area templates. Should that file be absent or still hold placeholders, Claude is told to respond: "The clinic hasn't been set up yet. Ask [supervising professor] to run `/cold-start-interview` first."

**What students hear about the clinic.** Part 1 of the walkthrough addresses practice areas and where out-of-scope matters are referred; the clients, their problems and their languages; the jurisdiction's courts, judges and local quirks; and case management, meaning how cases are tracked, where files live and what good documentation looks like. The fifth topic is supervision, where Claude is to be specific about the review that precedes anything going to a client or court.

**How it teaches.** The instruction reads "Don't lecture — check understanding." In the skill's example, a client with an eviction notice also mentions being undocumented. The student should note both issues in intake, and depending on the clinic's scope, the immigration question may call for a referral or a flag to the professor.